A real-estate listing tool written in PHP has a helper that adds extra body values to every Claude call. A developer used it to adjust one nested field of a parameter that the call already sets, and the other nested fields vanished from the request.

This is how `extraBodyParams` works in the Anthropic PHP SDK. The option, passed through `RequestOptions::with()`, adds keys to the request body. When a key matches a documented parameter, the extra value takes the place of that entire parameter, nested values included. The helper must therefore supply the complete value.

A simple case, on a call that also passes `maxTokens: 1024`:

```php
requestOptions: RequestOptions::with(extraBodyParams: ['max_tokens' => 2048]),
```

Here 2048 replaces 1024.

Query parameters follow a different rule. Each one should be set in a single place, either as a documented parameter or in `extraQueryParams`, and not in both.